A developer deletes the advisor line from an agent definition, sends the update to Claude Managed Agents (beta), and finds the advisor model still configured. That is expected for an agent of type `multiagent_20261001`: silence about the advisor means the existing one stays, so the primary thread can go on consulting it for guidance mid-turn. The update that actually removes it states the change inside the `multiagent` block by setting `advisor` to `{"type": "disabled"}`.